**We run IT for a multi-site charity. In what order did YMCA South Australia roll out Claude?**

Anthropic's case study describes a deliberately phased implementation in three stages. First came personal adoption, which served to prove the value of Claude. Next was the organizational rollout, with SSO (single sign-on) enforcement and domain capture. After that came infrastructure work that the case study calls ongoing: custom skills, MCP (Model Context Protocol) integrations and an AI Acceptable Use Policy. The custom skills in that third stage encode YMCA South Australia's organizational knowledge, brand standards and operational procedures.